**"Limit of 10 tunnels reached"**

This claude.ai message tells an Owner that a Claude Enterprise organization has hit its cap on MCP tunnels. Work with the person who runs the tunnel stack to remove a tunnel that you don't use, or ask your Anthropic account team about the limit. Removal archives the tunnel, and archiving is permanent. Running setup against an archived tunnel fails with status 400, and the remedy is to set up a new tunnel.